**Four hours of work, twenty hours on hold**

With the default lifetime of 24 hours, a workflow run that works for 4 hours and then sits paused at the session's budget for 20 has used all of its time. In Claude Managed Agents (beta), where such a run executes an agent-written program, paused time counts like working time. The agent may have set a different lifetime, and the client can't read that value from any event. Whichever lifetime applies, passing it ends the run with `timeout_error`.